The tech-news-embeddings dataset is split across several Parquet files, and loading them takes two inputs: a list of file URLs and a Hugging Face authorization token that the user creates or copies on the Hugging Face platform. The Claude Cookbook's MongoDB chatbot notebook (March 6, 2024) passes these to one Python helper, whose parameters are named `parquet_file_urls` and `hf_token`. That helper is `download_and_combine_parquet_files`, called as follows, where `parquet_files` is the URL list:

```python
combined_df = download_and_combine_parquet_files(parquet_files, hf_token)
```